**Launch checklist for Enterprise Managed Auth**

Enterprise Managed Auth (auto-connect) is available on Claude Team and Enterprise plans, and Anthropic marks only Verified connector directory listings as supporting it. Before declaring support, a developer confirms three items. Every pre-launch test case passes for each kind of identity assertion the server accepts, whether identity provider-issued or Claude-issued. The product's admin settings let a customer's administrator set trusted issuers. The directory listing and the setup documentation are both published.